**Fallback entry fields on streaming requests**

A fallback entry is one item in the list given to the Claude SDKs' client-side refusal fallback middleware (beta). It names a model and can change other request fields for the retry. On streaming requests, the Python, Go, and PHP middleware applies all of the entry's fields. The TypeScript, C#, Java, and Ruby middleware applies `model` and `speed` only.